A biotech analyst has a pile of separately answered questions about one registered trial and wants them turned into a readable write-up plus a short summary. In the Clinical Trial Forecast skill, part of the anthropics/life-sciences GitHub repository, that step is handled by the prompt file `clinical-trial-forecast/prompts/trial_checklist_condense.md`. It tells Claude to condense the item-level analysis of one trial into that trial's analysis document and its card.

The prompt is a template. Its placeholders carry the details of the run: `{{report_kind}}` for the kind of report, `{{indication}}` for the indication, `{{goal}}` for the report goal, `{{nct}}` for the trial's NCT id and `{{group_titles}}` for the worker group titles. It opens:

```
You are condensing the item-level analysis of ONE trial into the trial's analysis document and card, for a {{report_kind}} in "{{indication}}" (report goal: {{goal}}).
```